**Q: A teammate says the Python `create` call for Claude Tag channels is harmless to rerun since it only makes new records. Is that right?**

Not quite. Here's the call in the Claude Tag API (beta, Claude Enterprise only), which sets up a Slack channel and returns the channel object:

```python
client = anthropic.Anthropic()

channel = client.beta.organization.claude_tag.slack_channels.create(
    slack={"workspace_id": "T01ABCD2EFG", "channel_id": "C05HJKL6MNP"},
    settings={"instructions": "Link the relevant ticket in each answer."},
)

print(channel.id)
```

On a channel that's already set up, this request replaces every setting you send and keeps the ones you leave out. Rerunning the code above would overwrite whatever instructions the channel currently stores, including edits made since the last run. `channel.id` is the channel's ID in the API.